**Q: I'm fairly new to Claude plugins, and the name "AWS Context" doesn't tell me much. What is it meant to do for a team that uses coding agents?**

Its stated purpose is to ground coding agents in what your organization knows. The Claude marketplace listing for AWS Context, a plugin made by Amazon Web Services, opens its description with the words "Ground coding agents in your organization's knowledge with AWS Context". Grounding here means that an agent writing or changing code works from the organization's own knowledge. The listing ties this to what it calls your agent context graph, which the plugin lets you retrieve from, correct or extend. That description of the plugin's purpose is the claim made in its marketplace listing.